**Q: I ran Opus 5 at High effort for serious analysis. A colleague says Medium is enough on Claude Opus 5.5. Is she right?**

As a starting point, yes. Medium is the default effort level for Claude Opus 5.5, and Anthropic reports that on its coding and knowledge-work evaluations, Opus 5.5 at Medium matched or beat Opus 5 at High. Effort affects how long the model thinks. According to Anthropic, higher settings think longer and cost more without always producing better work. Its recommendation, published November 12, 2026, is to start at Medium and move up to High when Medium stalls on a task.